A cache breakpoint, set with `cache_control` on the Claude API, marks a position where a request writes a prompt cache entry. Later reads can land only on positions where a previous request wrote one. Because of this, a broken prefix makes `cache_read_input_tokens` collapse, often to zero, without pointing at the spot that changed. The `usage` fields establish that a break occurred. Finding the exact point takes a payload diff or, where the platform has it, cache diagnostics.